# Questions developers ask before running computer use for the first time

The computer use tool lets Claude operate a desktop through screenshots, mouse and keyboard. Its current form on the Claude API is the `computer_toolset_20260801` client toolset, which needs no beta header and isn't currently available in Claude Managed Agents.

**Does Claude log in to my machine?**
No. Claude never has a direct connection to the desktop. Your application receives Claude's tool use requests, converts each one into an action in your environment, captures what came out (a screenshot or command output, for instance) and sends that back to Claude.

**What do I have to provide?**
A sandboxed computing environment in which Claude can safely work with applications and the web. It has five parts: a virtual display, a desktop environment, applications, tool implementations and an agent loop.

**How is that sandbox kept apart from everything else?**
Anthropic's reference implementation puts the entire environment in a Docker container for security and isolation. Port mappings let you view the environment and interact with it.

**Which part makes the task move forward?**
The agent loop, which is the core of computer use. It is a cycle: Claude asks for tool actions, your application carries them out, and the results go back to Claude for its next decision.

**Can that cycle run forever?**
It stops normally when Claude answers without requesting any tools, which means the task is complete. It should also stop at a maximum number of iterations. Anthropic's simplified Python loop takes a `max_iterations` argument that defaults to 10. Without such a cap, an infinite loop could produce API costs you didn't expect.